`/context all` expands the per-item breakdown of Claude Code's context window report. It matters in fullscreen mode, where plain `/context` collapses that breakdown. The report covers what occupies the current session's context window, including memory files, skills, MCP tools and custom subagents, so adding `all` in fullscreen mode brings the individual items into view.

```
/context all
```